Where a cut falls decides how much it costs. Take a Claude API conversation with thinking blocks from turns 1 through 8. Dropping those from turns 1 and 2 forfeits only that early reasoning, and the blocks from turns 3 through 8 stay valid. Dropping only the block from turn 4 invalidates the blocks from turns 5 through 8. This asymmetry comes from preserved thinking, which accepts an unbroken run of the original blocks and does not accept a run with a hole in it.